Zipped into one archive or sent file by file, a directory containing `SKILL.md` plus supporting files can be uploaded to your workspace so that agents in Claude Managed Agents (beta) can use it as a custom skill. Developers used to the Files API should note that this upload does not pass through it. The destination is the Skills API, and the operation that accepts the bundle is Create Skill.